Why can't an administrator create a key in the Claude Console after subscribing to Claude Models on Google Cloud (Anthropic managed)? The Anthropic organization produced by setup has no API keys, because Google Cloud handles access and callers present Google access tokens. The Python client below is built without a key:

```python
from anthropic import AnthropicGoogleCloud

client = AnthropicGoogleCloud()
```

A value left over in `ANTHROPIC_AUTH_TOKEN` or `ANTHROPIC_API_KEY` changes nothing here, since this SDK client ignores both variables.